**Q: We have two plugins that hold our visual styles. How do I tell Claude Desktop on 3P to use them for slides, and which one wins?**

List them in `artifactsDesignSystemPlugins`, the managed-configuration key that the app calls "Design systems." It is an array of strings, available since version 5.11492.0, naming the plugins Claude may use as design systems in Design and Slides. Write each as `name@marketplace`. The first entry is the default.

```json
{
  "artifactsDesignSystemPlugins": [
    "brand-core@acme-plugins",
    "brand-events@acme-plugins"
  ]
}
```

Here `brand-core` is the default; the plugin and marketplace names are examples. The list has no effect until Artifacts (`artifactsEnabled`) is on, along with Design, Slides, or both. Each plugin's marketplace must also be added to Plugin marketplaces and pinned there.